A hobbyist running an online chess club wants a native Linux video app where she appears in one panel, her opponent in another, with text chat and the freedom to swap headsets mid-game.

The videosdk-linux-gtk-quickstart template for the Zoom Video SDK lists those features. According to the Zoom plugin's video-sdk/linux skill, it provides a GTKmm 3.0 native Linux GUI, video rendering with SDL2 and Cairo, ALSA audio integration, device hot-swapping, separate self and remote video panels, and a chat system.

It needs five packages, and the finished program is called `SkeletonDemo`:

```bash
sudo apt install -y libgtkmm-3.0-dev libsdl2-dev libasound2-dev libcurl4-openssl-dev cmake

cd videosdk-linux-gtk-quickstart/src
mkdir build && cd build
cmake .. && make

cd ../bin && ./SkeletonDemo
```

The repository is at https://github.com/tanchunsiong/videosdk-linux-gtk-quickstart.